Amazon Bedrock (bedrock-runtime) is the one platform on which Claude Fable 5.2 has a prefixed model ID: `global.anthropic.claude-fable-5-2`. The other five platforms use the short form, `claude-fable-5-2`. They are the Claude API, Microsoft Foundry, Claude Platform on AWS, Claude Models on Google Cloud (Google managed), and Claude Models on Google Cloud (Anthropic managed).